Six paused responses back to back end the program in Anthropic's sample Go loop for Claude tool use: the first five are resumed and the sixth triggers `log.Fatal`. Four paused responses followed by a `tool_use` response are harmless, since the unpaused one clears the tally and counting begins again from zero. Paused here means `anthropic.StopReasonPauseTurn`, which a server-side tool causes by reaching its iteration limit. The tally is an integer named `pauses`, declared outside the loop and compared with `pauses > 5`.

```go
if resp.StopReason == anthropic.StopReasonPauseTurn {
    pauses++
    if pauses > 5 {
        log.Fatal("turn still paused after 5 resumes")
    }
    continue
}
pauses = 0
```